A brewery's ingredient planner hardcodes two rounds of lookups, yet some questions need one lookup and others need three. The developer wants the program to keep going until Claude has an answer.

The Python loop for thinking with tools on the Claude Messages API uses `stop_reason` to decide. A value of `"tool_use"` means Claude is waiting for results, and anything else ends the loop:

```python
while True:
    response = send()
    messages.append({"role": "assistant", "content": response.content})
    if response.stop_reason != "tool_use":
        break
    results = [
        {
            "type": "tool_result",
            "tool_use_id": block.id,
            "content": RECORDS.get(str(block.input["id"]), "Not found"),
        }
        for block in response.content
        if block.type == "tool_use"
    ]
    messages.append({"role": "user", "content": results})
```

`send()` calls `client.messages.create` with claude-opus-5-6, adaptive thinking, the tools and `messages`. `RECORDS` is a dictionary of data by ID. The append comes before the check, so the final answer is stored too.